**Vendor is shipping a new API version. Can Claude Code help with the migration, or is it only for new clients?**

It covers migrations too, according to Anthropic's guide "How to integrate APIs seamlessly" (October 27, 2025). The guide says that Claude Code, the agentic terminal tool that works in your development environment, can analyze the schema differences between API versions. It can then generate migration code that maintains backward compatibility during the transition period. The guide pairs this with its design advice for version changes: versioned clients that support multiple API versions simultaneously, schema validation to catch breaking changes early, and adapter layers that translate between old and new response formats.